**Q: We already push Claude Code policy to our Windows laptops, and half the team works in WSL. Can WSL pick up the same policy?**

It can, through `wslInheritsWindowsSettings`. This key makes Claude Code on WSL read the managed settings you deploy on Windows.

Location matters. The key has to be set on the Windows side, in one of two places:

- the HKLM registry
- a file under `C:\Program Files\ClaudeCode`, the directory that holds `managed-settings.json` on Windows

`wslInheritsWindowsSettings` is a managed-only key, which means Claude Code reads it only from a managed source. A developer can't turn on the inheritance from a user or project settings file, because the key has no effect there.